Luis, a freelance data analyst, has been studying Claude Code during lunch breaks and has just finished the lesson on hooks in Claude Code 101. With ten minutes left before a client call, he wonders how much of the course remains and whether there is a test he needs to set aside an evening for.

He has time now. Claude Code 101 on Claude Academy ends with one quiz, labeled "Course quiz" and marked "Quiz 1 of 1", and it is listed at 3 minutes. It comes directly after "Hooks", the final lesson of the "Customizing Claude Code" part. The item after the quiz is the completion badge. Luis moves on from "Hooks" to the course quiz, and the completion badge is up next.